**Decision guide: which Outreach tool in Claude fits the lookup?**

The Outreach plugin in the Claude marketplace on claude.com puts Outreach knowledge and actions inside Claude. According to its listing, the point is for teams to move faster, combine insights across systems and finish advanced revenue tasks with no need to switch tools. Choosing among the plugin's tools comes down to two questions.

**First, what kind of data is wanted?**

- For Kaia meetings, the tool is `fetch_kaia_meetings`.
- For emails, it is `emails_search`.
- For a sequence, it is `sequence_search_by_name`, which looks sequences up by name.
- For a prospect, account, opportunity or user, the second question decides.

**Second, what is already known about the record?**

Each of those four record types has three lookup tools, one for each kind of identifying detail.

- With the record's ID in hand, the get-by-ID tool applies, such as `prospect_get_by_id` or `account_get_by_id`.
- With only a name, the name search applies, such as `prospect_search_by_name` or `opportunity_search_by_name`.
- With an external ID, the tool ending in `search_by_ext_id` applies, such as `prospect_search_by_ext_id` or `user_search_by_ext_id`.

A seller who remembers only what an opportunity is called therefore matches `opportunity_search_by_name`, and one who holds an account's ID matches `account_get_by_id`.

**What the listing claims for the platform behind the tools**

The marketplace listing says that Outreach embeds agentic AI across every revenue workflow. It credits this with higher sales productivity, a boosted pipeline, and the visibility and predictability that leaders need to grow revenue at scale.